**Q: First time writing hooks with `claude-agent-sdk` in Python. How do I make a hook apply only to shell commands, or only to file writes and edits?**

Use the `HookMatcher` dataclass, the Python Agent SDK's configuration for matching hooks to specific events or tools. Its `matcher` field is a tool name or pattern, such as `"Bash"` or `"Write|Edit"`, and defaults to `None`. Its `hooks` field is the list of `HookCallback` functions to execute and defaults to an empty list.

```python
async def my_hook(input, tool_use_id, context):
    ...

bash_matcher = HookMatcher(matcher="Bash", hooks=[my_hook])
file_matcher = HookMatcher(matcher="Write|Edit", hooks=[my_hook])
```

Because `hooks` is a list, one matcher can hold several callbacks.